**If `thinking.supported` comes back true for a Claude model, am I done checking? Same question for `effort.supported`.**

Only if you don't care which variant is available. In the Models API, `capabilities.thinking` and `capabilities.effort` each have a top-level `supported` flag with finer flags beneath it. `thinking.types` holds `enabled` and `adaptive`, while `effort` holds `low`, `medium`, `high` and `max`.

A true top-level flag does not imply every variant. Claude Opus 4.8 (`claude-opus-4-8`) reports thinking as supported, yet `types.enabled.supported` is false and `types.adaptive.supported` is true. Check the exact variant you plan to use, as in this Python SDK example:

```python
m = client.models.retrieve("claude-opus-4-8")
if caps := m.capabilities:
    caps.thinking.types.enabled.supported   # False
    caps.effort.max.supported               # True
```